**Authenticating MCP tunnel setup with SPIFFE, Vault or a sidecar**

A cluster that gets identity tokens from Vault, SPIFFE or a cloud-SDK sidecar can use them when installing a Claude Platform MCP tunnel, which is in research preview. The Anthropic Helm chart's setup component, which signs in with Workload Identity Federation, normally receives a projected Kubernetes ServiceAccount token. Replacing it takes two steps. First, make the other provider's OIDC token available as a mount through `setup.extraVolumes` and `setup.extraVolumeMounts`. Second, tell the chart where it is mounted. The setup component finds the token via the environment variable `ANTHROPIC_IDENTITY_TOKEN_FILE`, which the chart fills from the value `api.wif.tokenFile`.